**Remove this scope in Claude Tag**

`Remove this scope` is an option in the ⋯ menu on a channel's page in Claude Tag (Claude in Slack, Team and Enterprise plans), if the menu lists it. It deletes that channel's transcripts, memory, routines and published artifacts. It leaves behind notes saved to shared workspace memory and transcripts in other channels, which disconnecting the workspace does delete. The pages, tickets and pull requests Claude Tag created in connected tools also remain, and they are yours to clean up.